Filling in a credentials request form, a developer at a car-rental company has to name the permissions her script needs. The script will look up the company's own add-ons and swap them in and out of Claude's Slack setup for branch managers.

That work goes through the Claude Tag API, a beta available only to Claude Enterprise organizations, and changes the plugins of a Claude Tag Bundle, which gives Claude tools in Slack. Beyond the general Claude Tag API prerequisites, she needs an Enterprise Admin API key, stored in `ANTHROPIC_API_KEY`, with three scopes:

| Scope | Purpose |
|---|---|
| `read:claude_tag` | Read a Bundle's plugins |
| `write:claude_tag` | Change them |
| `read:plugins` | Find the organization's plugin IDs |

She also needs the Bundle's ID, which starts with `capp_`. Because `write:claude_tag` alone is enough to add a plugin, and so add code to sessions, few people should hold the key.